IDC Quanta is a connector listed in the Claude marketplace on claude.com. It connects Claude to IDC's research library, which the listing describes as trusted and proprietary IDC research and data. With the connection in place, that research and data can be embedded into Claude's answers, outputs and artefacts, and each figure comes with a citation showing where it originated. The listing page offers an "Add to Claude" link.